Editors of a neighborhood newsletter tool stay logged in for weeks. The developer wants to recheck now and then that an editor's access is still in place without sending them to a login screen, but the login response holds nothing to renew with.

Signing in with Claude (a Beta Service on Claude Platform) returns `refresh_token` only when the sign-in included the `offline_access` scope. **Offline access** must first be turned on in the app's **Permissions** tab. The response then also has `refresh_token_expires_in`, the seconds until that token expires. Without a refresh token, this field is absent.

When the tool needs a current ID token, it sends a token request with these parameters, alongside its client authentication:

```
grant_type=refresh_token
refresh_token=<stored refresh token>
```

An ID token from a refresh has fewer claims, with no `nonce`, `auth_time`, `email_verified`, or `amr`.